The held-away alts check in `/pre-meeting`, a skill in Anthropic's Claude for Financial Advisors plugin, reads a connected alternative investment platform for a household. When the read returns `NOTHING FOUND`, or a count of none, the prep doc says nothing was found in the platform for the household. It also gives what the read searched or, for a count of none, what Claude asked it for. When the platform is connected but the read comes back `PARTIAL`, the line reads "— alts coverage not checked; run /alts-brief if this household holds alternative investments".